**Q: I've been reading up on how Claude Code grew in its early releases. My understanding is that it could open a link I pasted before it could search the web. Is that right?**

That order is correct. Claude Code 0.2.53 introduced a web fetch tool, which let Claude view URLs that the user pasted in. Web search came in a later release: the Claude Code changelog lists "Claude can now search the web" under version 0.2.105. Between the two, version 0.2.59 improved the progress indicators for the bash and fetch tools, and version 0.2.70 let Claude run multiple web queries in parallel.